**The SSE response stream of an MCP request**

An SSE (Server-Sent Events) response stream is what a Model Context Protocol (MCP) server returns with `Content-Type: text/event-stream` on Streamable HTTP, revision 2026-07-28. Before the final response, the server MAY send JSON-RPC notifications on it, for example `notifications/progress` or `notifications/message`. Any such notification MUST relate to the client request that originated the stream. The final JSON-RPC response SHOULD terminate the stream.